A DevOps contractor has just registered a client's OpenTelemetry collector and wants to see whether it can be reached, without waiting for real traffic. He plans to adjust the headers and try again several times in a row.

The Claude API's Test a Telemetry Destination endpoint is built for this check:

```
POST /v1/organizations/telemetry_destinations/{destination_id}/test
```

It sends one test span, named `anthropic.test`, to the destination with its registered headers, once and without retries, and reports the destination's answer. He can look for a span called `anthropic.test` in the collector to see whether it arrived.

His repeated attempts need pacing. Callers should wait 10 seconds between tests of one destination, because a request that comes sooner may be answered with status 429. Since each call sends a single span with no retry, another attempt means making another call after that wait.